Building and editing a presentation from Claude involves starting a deck, adding or removing slides and creating a theme. Tools named for each of those steps appear together on one Claude marketplace listing: `create-presentation` and `create-presentation-with-variables` for whole presentations, `add-slide-from-template`, `compose-slide` and `delete-slide` for slides, and `create-theme` for themes. All six belong to the Pitch plugin.